Partway through building a bike-shop agent that looks up compatible parts, a developer appends a separate line reading "about four minutes so far" wherever it seems to fit. The format Anthropic measured with Claude Opus 5.5 on the Claude API is more exact. It is an elapsed-time clock in whole seconds, added before every request, including the first, to the end of the newest `user` message.

```python
clock = f"[elapsed {int(elapsed_seconds)}s]"  # for example, [elapsed 252s]
```

Placement depends on what the message holds. On the first request, the clock sits in its own text block after the task. When the message carries tool results, the clock goes at the end of the last tool result's text, after a blank line:

```text
...text of the last tool result

[elapsed 252s]
```

Anthropic's runs paired this clock with a sentence in the task saying that time matters.